**Q: Does Microsoft Foundry (hosted on Anthropic) trail the Claude API on which models take a `system` role inside `messages`?**

For the Messages API, the two lists match. Mid-conversation system messages, meaning `{"role": "system"}` entries appended partway through a conversation, are available on Microsoft Foundry (hosted on Anthropic) with Claude Fable 5.2, Claude Mythos 5.2, Claude Fable 5.1, Claude Mythos 5.1, Claude Fable 5, Claude Mythos 5, Claude Opus 5.6, Claude Opus 5.5, Claude Opus 5, Claude Opus 4.8, Claude Sonnet 5.6, Claude Sonnet 5.5 and Claude Haiku 5.5.

Check which hosting option you're on, though. These thirteen models are for the Anthropic-hosted option, and Microsoft Foundry (hosted on Azure) has its own, shorter list.